A university's staff already sign in to everything through Ping in their browser. Dr. Okafor, who manages the research computing desktops, wants Claude Desktop to fetch each person's settings after that same familiar sign-in, without building a new login system.

Her configuration endpoint is a bootstrap server, and the mode that fits is **separate identity provider (PKCE)**. It suits users who sign in through an existing OIDC provider: Microsoft Entra ID, Okta, Ping, or another provider that doesn't require a client secret. Claude Desktop runs an OAuth authorization-code grant with PKCE in the system browser and sends the resulting token to the bootstrap server. She selects this mode by setting two MDM keys, `bootstrapUrl` and `bootstrapOidc`. A provider that demands a client secret falls outside this mode.